**Questions and answers: the Claude Academy course on giving Claude the right context**

**Who is the course for?**
It is meant for developers whose requests are approaching the limit of Claude's context window, the space that holds what Claude receives in a request. Typical cases are an app that sends a steadily rising number of files and an agent whose conversations run longer and longer.

**What does it teach about files and search results?**
Learners practice three things: giving Claude the right files and search results, knowing what that material costs in tokens (the units that measure how much room content takes), and fitting it inside the context window.

**Does it cover agents?**
Yes. A learner who finishes the course can keep an agent going through many turns without running out of room in the context window.

**What should a learner have done beforehand?**
The general prerequisite is having already made a first request to Claude. The agent lessons assume more: knowledge of tool calls and of the agent loop, the cycle of requests and tool calls that drives an agent. The Claude Platform 101 course teaches both of those topics.

**Is Python experience needed?**
The course's code is written in Python. Being able to read it is enough.

**Does someone who has made requests but never built an agent qualify?**
That person meets the first-request prerequisite. The agent lessons take tool calls and the agent loop as known, so Claude Platform 101 is the course that supplies the missing background for those lessons.